**Exporting memory versions**

Exporting memory versions through the API is how to preserve Claude Managed Agents memory history for longer, since past versions might be deleted after 30 days. A version is an immutable snapshot of a change in a memory store (beta). In Python, list the versions of memory `mem` in `store` and retrieve each one, because retrieval adds the full `content` body.

```python
versions = client.beta.memory_stores.memory_versions.list(store.id, memory_id=mem.id)
for v in versions:
    full = client.beta.memory_stores.memory_versions.retrieve(
        v.id, memory_store_id=store.id
    )
    print(full.content)
```